**Rust here. What do the builder calls look like for telling Claude a tool is still running?**

The Claude Rust SDK supports async tools on the Messages API, where a slow call gets an immediate running result and its outcome follows in a later message. Build a client with 10 retries first:

```rust
let client = anthropic::ClientBuilder::from_env().max_retries(10).build()?;
```

Declare the wait tool with `.add_tool(WaitTool20261101::new().max_wait_seconds(600))`. Claude calls it when it has nothing to do until a result comes, and your application does the waiting.

The running result starts from the tool call itself:

```rust
call.result("...").status(ToolResultBlockParamStatus::Running)
```

Replace `"..."` with your text, for example a note that the tests have started and are still running.